**Keeping tool server definitions off the command line**

Lars ships a desktop app that starts its own pinned copy of Claude Code. He would rather his tool server definitions not be passed as command-line arguments.

Version 0.3.326 of the Claude Agent SDK for TypeScript added `mcpServersDelivery: 'initialize'`. It sends `mcpServers`, the MCP server definitions, in the initialize request instead of on Claude Code's command line. It needs the bundled Claude Code or newer.

That release also deprecated command-line delivery, `'argv'`, which was then the default, and announced that a later release would default to `'initialize'`. Version 0.3.333 made that breaking change. From then on, apps that start their own Claude Code older than 2.1.326 with stdio, HTTP or SSE `mcpServers` must update it or set `'argv'`. Lars should update his pinned copy to use `'initialize'`, or set `'argv'` until he can.